A message about an address that didn't pass a check blocks Claude from a textile mill's production schedule tool. The developer knows the tool's hostname but not which address the connecting software actually sees.

The message is `IP validation failed`, logged by the proxy of an MCP tunnel in Claude Enterprise as it forwards requests to an internal Model Context Protocol (MCP) server. Diagnosis starts with resolving the server's hostname:

```bash
dig +short docs-mcp.example.corp
```

The developer substitutes the schedule tool's own hostname. Where the command runs matters: on the proxy's host or, for a Helm install, from a pod in the cluster. If the resulting address is legitimate, the mill can allow another address range. IP validation stays on either way. For a research preview tunnel, these steps apply only on release 3.0.0 or later.